Someone looking in the Claude plugin marketplace on claude.com for an integration with the Sanity content platform will find one that packages an MCP server together with agent skills and slash commands. All three components belong to a single plugin, which the marketplace lists under the name Sanity.